"No source code is transmitted — only anonymous usage metadata is reported to the Opsera analytics dashboard." That claim about what data is sent appears in a listing in the Claude plugin marketplace on claude.com. The listing belongs to the Opsera DevSecOps plugin, an agent that analyzes codebases for security vulnerabilities, architectural risks and compliance gaps.